A Pro, Max, or Ultra plan and either an iPhone or the Android app are what a person needs to have Claude translate a face-to-face conversation on screen and aloud. In Claude for iOS the support covers iPhone only, and the other option is Claude for Android. The feature that carries these plan and platform conditions is live translation, and its release status is beta.